Registration order decides what a logging middleware can observe alongside client-side fallback. Client-side fallback is a beta Claude Platform feature whose SDK middleware retries refused requests on a developer-supplied list of models. Any SDK middleware registered after the fallback middleware sees every request, so it can record each attempt. A logger belongs in that later position when the goal is a full trace of the retries.